**`session.error` compared with `session.status_rescheduled`**

`session.error` is the Claude Managed Agents event stating that an error occurred during processing. `session.status_rescheduled` carries different information: a retryable error has happened, and the session is (re)scheduling and ready for the orchestration system to pick it up. The first reports the error itself, while the second reports a change in the session's status. Neither means that the agent is working. That state has its own event, `session.status_running`, sent when the session starts running and the agent is actively doing work.